Tseha, listed in the Claude marketplace as a way to deliver an organization's development standards to Claude, provides component information at two levels. The first is the full list of UI components in the organization's design system, with import paths and usage context. The second is a complete spec for each component, which covers its props, variants, examples and anti-patterns.